**A conversation before a release: one run is not enough**

Priya had tested her support route on the Claude API once at each effort level, the setting that controls how many tokens Claude spends on a response. She proposed shipping at `max`.

"What did you send it?" Tomás asked.

"The sample prompt about microservices."

"That prompt is meant to be swapped out. Use requests that our app really receives. Did you read what came back?"

"I compared tokens and seconds."

"Read the answers as well. The counts show what a level consumed, and the text shows whether you got anything for it."

Priya said that the top level seemed like the safe pick. Tomás pulled up Anthropic's example sweep on Claude Opus 5.5. There, `max` consumed about 5–10 times the output tokens of `xhigh`, the level just below it. Thinking tokens ran 2,958–6,427 at `max` against 234–275 at `xhigh`. "It costs much more," he said, "so it belongs only where we measure a gain."

"Fine, but a single pass still ranks the levels for me."

"Look at the lower levels in the same three runs on Opus 5.5. Thinking was 14–16 tokens at `low`, 77–97 at `medium` and 19–116 at `high`. One `high` run thought less than every `medium` run. If that had been your only sample, you would have had those two in the wrong order."

"So I need more samples."

"Many prompts, and then compare averages. Also treat those numbers as an example only, since counts depend on the prompt and the model."

Priya gathered a batch of real support requests and set up the comparison again across the levels.